**What does the Compliance API do when I read a local session transcript after our customer-managed encryption key has been revoked?**

The request fails. When your Claude Enterprise organization's customer-managed key is unusable, revocation being one example, `GET /v1/compliance/apps/sessions/local/{session_id}/messages` returns 503 Service Unavailable. The affected turns are not reported as `not_captured`.

A related value exists in the message schema: `cmek_key_revoked`, a `provenance.reason` for `content_unavailable` messages. It is reserved for content encrypted under a key that is unavailable, but the endpoint does not currently return it, because the 503 is produced instead. Handle both paths in your code: the 503 for current behavior, and `cmek_key_revoked` for forward compatibility.